Henrik maintains a sailing club's results page, which fills in its table with JavaScript. His test script opens the page and immediately looks for the rows, and it finds none, although he sees them in his own browser.

His script matches the common pitfall named in the webapp-testing skill, which is in Anthropic's anthropics/skills repository and guides Claude in testing local web applications with Playwright. The mistake is inspecting the DOM, the page's element structure, before waiting for `networkidle` on a dynamic app. The fix is one call placed between navigation and inspection:

```python
page.goto('http://localhost:5173')
page.wait_for_load_state('networkidle')
content = page.content()
```

The skill marks this wait as critical, and its purpose is to let the JavaScript execute. On a dynamic app, screenshots, content reads and selector discovery all belong after `page.wait_for_load_state('networkidle')`.